**Queue limit for cross-session messages**

Cross-session messaging in Claude Code, which lets Claude deliver text from one session to another, queues accepted messages in the receiving session for Claude to read. That queue holds at most 50 accepted messages. The cap is one of three measures that throttle message loops on the receiving side, alongside a per-sender rate limit on repeated messages and the dropping of identical repeats that arrive within a short window. It is a property of the messaging channel and applies wherever the feature runs.